**Q: My MCP App's embedded website won't load in Claude. The console has a CSP error mentioning `frame-src`, yet my web server logs show nothing. Is my logging broken?**

Empty logs are what you should expect with this error. A Content Security Policy error that names `frame-src` means Claude didn't allow your site's origin for that view, the rendered instance of your MCP App's UI. Your site receives no request in that case, so the server has nothing to record.

Claude has to allow an origin for your connector before the site loads in the `<iframe>`. It blocks origins for local servers and for directory connectors with a Community listing, and a Verified listing loads only the origins that the listing allows.